**A signature that no deployment tool reads**

An Argo CD deployment of the Claude Enterprise MCP tunnel stack says nothing about whether its artifacts were signed by Anthropic. The same gap exists with Helm and with Docker: none of the three inspects the signatures placed on the chart, the `tunnel-client` image, or the `tunnel-gateway` proxy image by Anthropic's release workflow. To close that gap, the engineer verifies all three artifacts ahead of every install or upgrade, using cosign 3 or newer.